All integration settings for a language school's scheduling agent live in one config file. A sync tool compares the file with what is stored and sends an update for every difference, and its author needs to know which differences an update can carry.

Credentials in a Claude Managed Agents vault (the agent's credential store) have four immutable fields: `mcp_server_url`, `secret_name`, `token_endpoint` and `client_id`. The sync tool therefore needs two branches:

- **Update in place** when the difference is a secret value or `display_name`. On environment-variable credentials, `injection_location` belongs here too.
- **Archive and create** when any of the four fixed fields differs. Archiving purges the old secret and frees the key for the replacement.

Stored secrets are write-only, so the tool cannot read the old value back. It must already hold the secret that the new credential will carry.